**Where's the on/off switch for web search in a Claude chat?**

It's in the "+" menu:

1. Click the "+" button in the lower left corner of the chat window.
2. Click "Web search" in the dropdown.
3. Look for the checkmark next to "Web search," which shows that it's enabled.

Clicking "Web search" again disables it and removes the checkmark, and you can re-enable it at any time.

There are two exceptions. On a Team or Enterprise plan account, an Owner or Primary Owner must first enable web search for the workspace in Organization settings > Capabilities. The new Claude experience has no web search toggle at all, because Claude searches the web when it helps.